Layout, typography and colors can be pulled out of Figma frames as structured design data and made available to Claude Code. Design variables and tokens can be fetched too, visual references can be captured for validation, and Code Connect can be used to map Figma components to a codebase that already exists. These are listed as key features of the Figma plugin in the Claude plugin marketplace.